An on-call trainee has been alerted twice in one night, once for each of two services. Investigation shows that a single underlying fault set off both alerts, and she is unsure whether to write one report or two.

In Anthropic's "Ship Your First Managed Agent" workshop sample, the fictional e-commerce team settles this in `memory-seed/postmortem-conventions.md`: "One incident per root cause." When two pages, meaning alerts sent to the on-call engineer, share a root cause, they are written up as one incident, and the second page is listed as a symptom. The trainee writes a single postmortem with the later alert recorded that way. The question is central to the workshop's scenario, in which inventory, checkout and cart pages fire inside half an hour and nobody yet knows whether this is one problem or three.